**Claude Opus 4.6 and Claude Sonnet 4.6: thinking mode**

Claude Opus 4.6 and Claude Sonnet 4.6 should both be called with adaptive thinking in the Messages API:

```json
"thinking": {"type": "adaptive"}
```

On this pair, `budget_tokens`, the parameter that sets a fixed token budget for thinking, has the status deprecated. That differs from removed, which is its status on Opus 4.7 and later, Sonnet 5 and later, and Fable / Mythos 5/5.1/5.2, where sending it brings a 400.